`ip_allowlist_range_too_broad` (400) comes from the Claude Admin API's IP allowlist endpoints, which are in beta, when a range that you add is wider than `/8` for IPv4 or `/32` for IPv6. The offending range is returned in `ip_range`, and the fix is to split it into narrower ones. Its counterpart for list length is 400 `ip_allowlist_too_many_ranges`, raised when a write would grow the list past 1,000 ranges. Remove or combine ranges to resolve it. A range or list that already exceeds these limits is allowed to stay.